An Amplify-hosted copy of the Claude Customer Support Agent quickstart needs permission to interact with Amazon Bedrock. Where the person deploying chose to create a new service role, that permission is granted after deployment. The role is identified by its Service role ARN, which is copied from "App settings" for the deployment in AWS Amplify. With the role located in the IAM (Identity and Access Management) console, the last step is attaching the "AmazonBedrockFullAccess" policy to it.